**Q: I can't find a slash command for board minutes in Claude for Legal's corporate-legal plugin. Is the feature missing?**

The feature exists as a skill without a slash command. The board-minutes skill drafts board or committee minutes in house format. Two other corporate-legal skills also have no command: deal-team-summary aggregates diligence findings into a deal briefing, and ai-tool-handoff detects Luminance or Kira and runs QA (quality checks) on bulk-tool output. This plugin in Anthropic's Claude for Legal also includes one scheduled agent, dataroom-watcher, which monitors uploads to the VDR (virtual data room) and posts checklist status.